Who is responsible for announcing a new signing key early? A moving company's engineer asks this while reviewing a quote-drafting service that gets its identity tokens from an Okta custom authorization server with a configured rotation schedule.

In this setup, the company should check for itself. The service reaches the Claude API through Workload Identity Federation, where Anthropic verifies each JWT against the issuer's public key set (JWKS). In `discovery` and `explicit_url` modes that set is cached, so a key used the moment it appears might fail for up to 1 minute.

Managed identity providers typically publish keys early on their own. Teams operating their own issuer should confirm that the rotation policy publishes each new key ahead of first use, by at least 15 minutes. That applies to this Okta arrangement, to a self-managed Kubernetes cluster, and to a SPIRE OIDC discovery provider.